**Iterating on a Cowork briefing**

A Cowork briefing is best refined in the conversation where it was first requested. Cowork is the workspace in Claude that queries connected tools such as Slack, Notion and dashboards. The first briefing request establishes context, and follow-up prompts in that conversation can refine the result without re-querying everything.